Following the workspace is what a Slack channel does when it stores no Claude Tag settings. That describes any channel that isn't set up. An auditor who compares Slack's channels with the results of the Claude Tag API won't find such a channel in those results and should record the workspace's settings for it. The behavior comes from how List Slack Channels works in this beta API for Claude Enterprise organizations: it holds only channels that are set up.